`inference.region` and `inference.project_id` tell a self-hosted Claude Managed Agents server on the `vertex` provider where in Google Cloud to make its model calls. The first (`CMA_INFERENCE__REGION`) is a location in Google Cloud's Agent Platform, and `vertex` always requires it. The second (`CMA_INFERENCE__PROJECT_ID`) is the Google Cloud project, which is required unless the Google credential names one. Neither setting has a default.